A user profile delete in the Claude API covers the profile itself and the details you supplied about the end customer, `name`, `external_user_details`, and `metadata` among them. Two kinds of data fall outside it. The first is your workspaces and whatever they store, for example files and message batch results. The second is the set of trust and safety records that Anthropic keeps about that user profile ID. Both remain after `DELETE /v1/user_profiles/{id}` succeeds.